# A note to a new teammate: your first Claude stream in PHP

Welcome aboard. Before you open the larger services, run the small program below. It calls the Claude API through the Anthropic PHP SDK and prints a haiku from `claude-opus-5-6` piece by piece. Streaming means that the reply reaches you as a series of events, not as one finished object. `$client` is an SDK client that you have already created.

```php
use Anthropic\Messages\RawContentBlockDeltaEvent;
use Anthropic\Messages\TextDelta;

$stream = $client->messages->createStream(
    model: 'claude-opus-5-6',
    maxTokens: 64000,
    messages: [
        ['role' => 'user', 'content' => 'Write a haiku'],
    ],
);

foreach ($stream as $event) {
    if ($event instanceof RawContentBlockDeltaEvent && $event->delta instanceof TextDelta) {
        echo $event->delta->text;
    }
}
```

Look at the arguments first. `model:`, `maxTokens:` and `messages:` are PHP named arguments, and they work only with SDK v0.5.0 or later. Up to v0.4.0 the SDK accepted everything in one `$params` array, so older code is shaped differently.

The `if` line tests two objects. The event has to be a `RawContentBlockDeltaEvent`, and the `delta` that it carries, which is the new fragment of content, has to be a `TextDelta`. Only then does the loop print `text`. A stream opened on `->beta->messages` needs the same pair of checks written with the `Beta`-prefixed classes from `Anthropic\Beta\Messages`.

Both imports above come from `Anthropic\Messages`, the namespace of the non-beta event and delta classes. You will soon meet `MessageAccumulator`, the helper that assembles events into a whole message. It is kept elsewhere, so its import line reads:

```php
use Anthropic\Lib\Streaming\MessageAccumulator;
```